**What `make reset` removes**

`make reset` in the long-horizon coding agent demo (anthropics/riv2025-long-horizon-coding-agent-demo, an archived repository built for the AWS re:Invent 2025 demo) deletes only three kinds of things: the git branch, the SSM parameters and the S3 buckets. It does not clear EFS. LEARNINGS.md warns that a stale `agent_state.json`, the state file a completed session leaves on EFS with `desired_state: "pause"`, therefore survives `make reset`.